# Which Get File Metadata request fits your platform?

Claude's Get File Metadata endpoint, part of the beta files API reference, has a curl form for each of four platforms. All four URLs end in `/v1/files/$FILE_ID` and send `anthropic-version: 2026-10-21`. The host and the authentication differ, so choose by where you access Claude.

**If you call the Claude API directly,** send your API key as a Bearer token.

```bash
curl https://api.anthropic.com/v1/files/$FILE_ID \
    -H 'anthropic-version: 2026-10-21' \
    -H "Authorization: Bearer $ANTHROPIC_API_KEY"
```

**If you use Claude Platform on AWS,** sign the request with SigV4 and name the workspace in a header.

```bash
curl https://aws-external-anthropic.$AWS_REGION.api.aws/v1/files/$FILE_ID \
    -H 'anthropic-version: 2026-10-21' \
    --aws-sigv4 "aws:amz:$AWS_REGION:aws-external-anthropic" \
    --user "$AWS_ACCESS_KEY_ID:$AWS_SECRET_ACCESS_KEY" \
    -H "x-amz-security-token: $AWS_SESSION_TOKEN" \
    -H "anthropic-workspace-id: $ANTHROPIC_AWS_WORKSPACE_ID"
```

**If you are on Google Cloud (Anthropic managed),** the project and workspace ID go in the URL, and gcloud supplies a Bearer access token.

```bash
curl https://claude.googleapis.com/v1/projects/$ANTHROPIC_GOOGLE_CLOUD_PROJECT/locations/global/workspaces/$ANTHROPIC_GOOGLE_CLOUD_WORKSPACE_ID/invoke/v1/files/$FILE_ID \
    -H 'anthropic-version: 2026-10-21' \
    -H "Authorization: Bearer $(gcloud auth application-default print-access-token)"
```

**If your deployment is Microsoft Foundry,** the resource name is part of the host and the key travels in an `api-key` header.

```bash
curl https://$ANTHROPIC_FOUNDRY_RESOURCE.services.ai.azure.com/anthropic/v1/files/$FILE_ID \
    -H 'anthropic-version: 2026-10-21' \
    -H "api-key: $ANTHROPIC_FOUNDRY_API_KEY"
```

Two of the four requests use an `Authorization: Bearer` header, but with different tokens: an API key for `api.anthropic.com` and a gcloud access token for `claude.googleapis.com`. Two of them identify a workspace, AWS in the `anthropic-workspace-id` header and Google Cloud in the path.